**Q: Why does outbound calling take up 24 operations in the Zoom Phone API? That seems like a lot.**

A: The Outbound Calling tag repeats the same six operations at each of four levels, which makes 24. The levels and their path prefixes are:

```
account      /phone/outbound_calling/...
site         /phone/sites/{siteId}/outbound_calling/...
user         /phone/users/{userId}/outbound_calling/...
common area  /phone/common_areas/{commonAreaId}/outbound_calling/...
```

At every level, two operations get and update countries and regions, and four operations list, add, update and delete exception rules. The count and the paths come from the Zoom Phone endpoint inventory in the Zoom plugin of Anthropic's knowledge-work-plugins repository.